`ant organization:users list` lists the members of your organization. It is one of the organization commands that Claude's `ant` CLI provides for the Admin API.

```bash
ant organization:users list
```

Managing an organization this way requires the latest version of `ant`. Signing in with the `org:admin` scope also requires that you hold the admin role. Such a sign-in reaches further than a usual one: it can make changes across the organization, while a usual sign-in works in one workspace.